**`pause_after_compaction` requests: three branches**

`pause_after_compaction`, set in the `compact_20260112` edit of a Claude Messages API request (beta header `compact-2026-01-12`), leads to one of three branches in the pattern that keeps recent turns.

1. The response contains no `compaction` block, so it is appended as the assistant's reply.
2. The block carries a summary, so the history becomes that block plus the kept turns and a second request goes out.
3. The block's `content` is `None` in Python, so nothing is replaced and the second request sends the full history.

With async tools, extra checks can require keeping the original messages even when a summary exists.